**My understanding is that house style lives in the claude-for-legal shared company profile, next to things like jurisdictions. Correct?**

Jurisdictions do belong there, but house style does not. The shared company profile used by the claude-for-legal plugins holds practice setting, company name, industry, what the company sells, size, jurisdictions, regulators, risk appetite and escalation names. The litigation-legal plugin's `/cold-start-interview` setup skill is instructed not to ask these again when the profile already exists. Plugin-specific questions stay with each plugin, and the examples given include playbook positions, review framework, house style and supervision model. So expect the litigation plugin to ask about house style itself even if another legal plugin has already saved your company details.